Claude Opus 4.7 introduced the tokenizer that is now current for Claude models. With it, 1M tokens corresponds to roughly 555k words, or about 2.5M Unicode characters. Models that came before Claude Opus 4.7 fit about 750k words into 1M tokens, so the same token count holds fewer words under the current tokenizer. All of these conversions are approximate.